`WebFetchTool20260318Param`, `MemoryTool20250818Param`, `ToolSearchToolBm25_20251119Param` and `ToolSearchToolRegex20251119Param` extend the Anthropic Go SDK's set of Anthropic-defined tools beyond web search, bash, text editor and code execution. Every name carries a version suffix followed by `Param`. The web fetch struct has a `UseCache` field, and setting it to `anthropic.Bool(false)` bypasses the cache. The two tool-search structs need their `Type` enum set.

```go
fetch := anthropic.WebFetchTool20260318Param{UseCache: anthropic.Bool(false)}
memory := anthropic.MemoryTool20250818Param{}
```